The remember skill in the CoSens plugin for Claude tells Claude to save items to cosens with the `memory_write` tool. Its description in the marketplace listing names four kinds of item: preferences, decisions, conventions and summaries. Two qualifiers apply to what gets saved, namely that it is short and that it is confirmed-durable.